**Three teammates, three compaction points**

A support engineer named Farid gets a puzzling ticket. Three data engineers use the same Opus 4.7 model in terminal sessions signed in to the company's Claude apps gateway. One has a 200K window, one compacts very late, and one compacts near 400K tokens.

Their Claude Code versions explain it:

- **Before v2.1.287**, Claude Code treated the Opus and Fable models as having a 200K window unless the model ID ended in `[1m]`.
- **Before v2.1.334**, sessions with the 1M window compacted at about 967K tokens.
- **From v2.1.334**, sessions on Opus 4.7 and later, Sonnet 5 and later, Haiku 5.5, and the Fable models use the 1M window and compact by default near 400K tokens, the auto-compact window tuned for those models.

Farid can align the three by having the two on older versions update to v2.1.334 or later.